Omar is building an internal dashboard that lists his company's agents. His table breaks on empty description cells, and the date column he labelled "last edited" never moves.

The agent object returned by Create Agent (`POST /anthropic/v1/agents`) in Claude Managed Agents on Amazon Bedrock (beta) explains both symptoms. It has `type: "agent"` and a unique `id` that starts with `agent_`. Some fields are null in normal use: `description` and `system` (the system prompt) are null until set, and `archived_at` is null if the agent is not archived.

The frozen date came from `created_at`, which records when version 1 was created and is the same on every version. The time at which a given version was written is in `updated_at`. Omar points his "last edited" column at `updated_at`, renders null descriptions as blanks, and shows an agent as archived only when `archived_at` holds a date-time.